Which names does the certificate file on each machine actually cover? A systems administrator at a regional museum can't remember. She runs the link from Claude Enterprise to the collections catalog on three Docker Compose servers, using a certificate the museum supplied, and she is fixing a wrong address.

For a Claude Enterprise MCP tunnel with your own server certificate, a domain or ID correction starts by checking the certificate against the correct domain. Docker Compose adds a second check. From the install's deployment directory on each host, print the names in the server certificate:

```bash
sudo openssl x509 -in data/tls.crt -noout -ext subjectAltName
```

Compare the output with the correct domain, which an Owner reads from the tunnel's page under **Organization settings > Tunnels**. This command supplements the certificate check and doesn't replace it. If a check fails, renew the server certificate for that domain before applying the change.